Porting Claude Managed Agents (beta) event handling from the Java SDK to the PHP SDK leaves `stopReason`, `retryStatus` and `evaluatedPermission` unchanged, but `workflowRunId` becomes `workflowRunID`. Moving to C# or Go capitalizes the first letter: `StopReason`, `RetryStatus`, `EvaluatedPermission` and `WorkflowRunID`. All of these are language-specific forms of the fields `stop_reason`, `retry_status`, `evaluated_permission` and `workflow_run_id`.